**Q: With most "turbo" options I've used elsewhere, I gave up some quality for speed. What do I lose in reasoning ability by enabling fast mode on Claude Opus 5.5?**

Nothing in intelligence or capabilities. Fast mode keeps the model you asked for and serves it with a faster inference configuration. A request to `claude-opus-5-5` with `speed: "fast"` is still answered by Claude Opus 5.5, and the same holds for the other models that support the feature.

The differences are elsewhere. Output arrives at up to 2.5x more tokens per second than at standard speed, and you pay premium pricing for it. So the decision is about cost versus generation speed, and capability doesn't enter into it. The gain applies to output tokens per second rather than to time to first token.